Data subject rights are amended frequently, with new state laws each legislative session, which is why effective dates must be noted when answering a Data Subject Access Request (DSAR). An unconfirmed rule is to be flagged as uncertain and escalated to an attorney for verification. Each invoked right also needs its governing law identified, whether GDPR, UK GDPR, CCPA/CPRA, another US state privacy law or a sectoral regime, with a pinpoint citation covering article or section, scope and carve-outs. Anthropic's privacy-legal plugin gives Claude these instructions in its dsar-response skill.